**Shortening a long job that splits into many parts**

When one agent has to take hundreds of items in sequence, each item waits for the one before it. Letting several agents handle items simultaneously can bring such a job to an end sooner, whether the items are documents to review or sources to compare against each other. Claude Managed Agents provides this through dynamic workflows, a beta feature in which the agent writes a program that runs many agents in the background and combines their output. It's controlled by `workflows` in a `multiagent` block of type `multiagent_20261001`, a type not offered on Amazon Bedrock.